**Briefing: an eval session at Code w/ Claude 2026 Tokyo**

One session at Code w/ Claude 2026 Tokyo, listed at claude.com/code-with-claude/session/tyo-ext-evals-for-taste, dealt with evals, meaning tests that measure how well a system built on a language model performs. Its description reports the building of a rubric-driven, replayable eval system. Rubric-driven means that results are judged against a defined set of criteria, and replayable means that the same cases can be run again. The material for the system came from real user projects.

The description claims that the system produced five kinds of signal: quality, cost, latency, error and token. It puts the turnaround at under 6 hours per model change. By the same account, the system went on to evolve into a development flywheel, a self-reinforcing cycle of improvement, and real user dissatisfaction signals were what powered that cycle. Real users therefore appear twice in the session's account, first through their projects and later through their dissatisfaction.

The event around the session was bilingual. English was the primary language for sessions, and the agenda marked those presented in Japanese, such as "The last mile is the spec" by Hitoshi Tsuyuki and Sumiki Hori of Tsukumo Labs Inc. Attendees had live simultaneous interpretation in both directions throughout the event. Demos and office hours both ran all day, under different rules. People could drop by for a demo between sessions, whereas office hours called for signing up in advance and were held in English.